**Q: I'm new to this. Before Claude edits a Word document with tracked changes using the resume-generator demo's docx skill, how does it get a readable view of what's in the file?**

It converts the document to markdown with pandoc. That is step one of the tracked changes workflow in the docx skill of the resume-generator demo, part of the anthropics/claude-agent-sdk-demos repository:

```bash
pandoc --track-changes=all path-to-file.docx -o current.md
```

The `--track-changes=all` option preserves tracked changes, meaning marked insertions and deletions, in the output file `current.md`. The same option also accepts `accept` and `reject`, but this step uses `all`. Claude then reviews the document to identify every change needed and group those changes into batches.